**A steady port, with or without app credentials**

Two colleagues at a logistics company disagree. Hana has no app ID for the shipping service she is connecting to Claude Code and only wants a predictable port for the login's return trip. Mateo insists that a port can be fixed only when an app ID is supplied too.

Hana can proceed without one. The `--callback-port` flag of `claude mcp add` sets the port for the OAuth callback of an MCP (Model Context Protocol) server, and it works in two ways. On its own, it is used with dynamic client registration, where Claude Code registers the client automatically:

```bash
claude mcp add --transport http \
  --callback-port 8080 \
  my-server https://mcp.example.com/mcp
```

Together with `--client-id`, it serves servers that use pre-configured credentials, meaning an OAuth app registered beforehand in the server's developer portal. Mateo's case is that second one.